One signing routine can serve Zoom meetings, webinars and Video SDK sessions if it takes whichever ID the RTMS webhook payload contains. The partner-built Zoom plugin calls this the generic approach:

```javascript
const idValue = payload.meeting_uuid || payload.session_id;
const message = `${clientId},${idValue},${streamId}`;
```

For a Video SDK session, the identifier that goes into the HMAC-SHA256 handshake message is `session_id`. For a meeting or a webinar it is `meeting_uuid`; a webinar is not signed with `webinar_uuid`, a point that the plugin's RTMS connection architecture guide marks as important.